**Does the compliance feed only cover what our own people do, or would it show an Anthropic employee looking at our data?**

It covers that case too. The Compliance API activity feed, `GET /v1/compliance/activities`, includes the `anthropic_access` activity, which records that an Anthropic employee accessed customer data under a permitted access reason.

The `reason_code` field gives that reason as `"incident_response"`, `"safety_review"` or `"unspecified"`. The optional `accessed_at` field, in date-time format, says when the data was accessed, and it can be null. Use `activity_types[]=anthropic_access` as a query parameter to list only these records.